**Rereading earlier output while an agent is still producing more: possible in the `ant` terminal view?**

*I'm worried each new event will yank me back to the bottom of the transcript.*

It won't. In the terminal view of `ant beta:sessions connect <session-id>`, PgUp and PgDn move through the Managed Agents session transcript, and scrolling up pauses live following. You can read an earlier passage at your own pace. When you want to track the session live again, press End, which resumes following.

What pauses is the view's following of new output. Stopping the agent itself is a separate action on a separate key: Esc, which sends a `user.interrupt` event.